Helm, cluster nodes, and Docker need outbound TCP 443 to `us-docker.pkg.dev`, or to your own registry mirror, when you install or upgrade the Claude Enterprise MCP tunnel stack. The cosign tool, used for verification before an install or upgrade, has its own destinations: `us-docker.pkg.dev` and `tuf-repo-cdn.sigstore.dev`, both on TCP 443.